**Q: I'm building a small app on the Claude API, and users will type in big multiplication and division problems. Can I have my own code do the math while Claude handles the conversation?**

Yes. The Claude Cookbook recipe "Using a calculator tool with Claude", published April 3, 2024, demonstrates this pattern in Python. You give Claude a custom calculator tool, meaning a function in your application that you describe to Claude. When a user asks an arithmetic question, Claude requests the calculator and supplies a mathematical expression. Your application's code computes the value and sends it back, and Claude uses that value in its answer. The recipe's calculator evaluates expressions with `eval()`, which it flags as bad practice used for demonstration only, so choose a safer evaluator for production.